**Choosing values for `source`**

`source` is the required field of a Claude API `search_result` block that holds the URL or identifier of the content, and citations of that result carry the value you provided. Best practice has two parts: use clear, permanent URLs, and keep one source format across the whole application.

```json
{
  "type": "search_result",
  "source": "https://docs.company.com/pricing",
  "title": "Pricing Plans",
  "content": [{ "type": "text", "text": "The Starter plan costs $10 per user per month." }],
  "citations": { "enabled": true }
}
```

A second result from the same application would follow the same pattern, such as `https://docs.company.com/overview`.